**How do I get Claude to sign our members in to a connector without an identity provider?**

Set up Claude-issued auth (beta, Team and Enterprise plans) once per supported connector:

1. Select the connector in Organization settings > Connectors.
2. On the Configuration tab, click "Set up" next to Managed authorization.
3. On the Connect step, select "Claude-issued" under Identity source.
4. Copy the issuer URL, which is unique to your organization.
5. Add it as a trusted issuer for your workspace in the service's admin console, following the provider's linked setup guide. If you aren't an admin there, send an admin the URL and guide.
6. Paste any workspace or tenant ID the service provides into Claude's tenant field.
7. Click "Test connection," then "Enable and continue."
8. Choose who gets the connector. All roles do by default.